**Q: My DB password is mounted from a Kubernetes Secret. I stuck `${file:/run/secrets/db-password}` in the middle of `postgres_url` in the Claude apps gateway config and it never gets substituted. Why?**

A `${file:/path}` reference in the Claude apps gateway's `gateway.yaml` works only when it is the entire value of a field. Unlike `${VAR}`, it is not expanded inside a longer string such as a connection URL. Take the password out of `postgres_url` and set `store.password` instead:

```yaml
store:
  password: ${file:/run/secrets/db-password}
```

At boot the reference resolves to the contents of the file at that absolute path, trimmed. It fits Kubernetes Secret volume mounts like yours, as well as Vault Agent and SOPS.